An events coordinator worked with Claude in a Slack thread on vendor comparisons two weeks ago. She now wants to continue and assumes she must explain everything again. A colleague has also deleted a few messages from that thread, believing Claude would forget them.

With Claude Tag, Claude working inside Slack, a thread is durable. The thread stays in Slack, and everything Claude read and said in it is kept in the session's transcript on Anthropic's side. She can reply in the same thread, and the session picks up where it left off, for as long as the session is kept.

Her colleague's assumption is wrong: deleting messages, or the whole thread, in Slack doesn't remove them from that transcript. Messages Claude already read remain in it after they disappear from the channel.